`client.messages.create` in Python can compare Claude models side by side when it is called in a loop that changes only the `model` field. The prompt and `max_tokens` stay the same on every request. Here `client` is a Claude API client and `prompt` holds the text being tested.

```python
models = ["claude-haiku-4-5", "claude-sonnet-5", "claude-opus-5"]

for model in models:
    response = client.messages.create(
        model=model,
        max_tokens=300,
        messages=[{"role": "user", "content": prompt}],
    )
    print(model, response.usage)
```

The output lists Claude Haiku 4.5, Claude Sonnet 5 and Claude Opus 5, each with its input and output token counts from `response.usage`.